When a customer asks for something the business does not sell, a support prompt for Claude can show the desired reply as well as state a rule. Anthropic's Acme Insurance chatbot on the Claude API does this with a small-business question about commercial insurance. The written answer has three moves: a courteous statement that the product is unavailable, a mention of the car and electric car policies Acme does have, and an offer of further detail. This guardrail demonstration is the first sample interaction, tagged `<example 1>`.